Rafael has two scripts that run when Claude Code closes: a slow upload of session statistics and a temp-file cleanup. He wants only the upload to get extra time.

Both are `SessionEnd` hooks, handlers that run when a session ends, with a default timeout of 1.5 seconds. Rafael sets `timeout` in the upload hook's own configuration. He doesn't need to adjust the overall time budget for these hooks, because Claude Code raises it automatically to match the highest per-hook `timeout` in his settings files, up to 60 seconds.

Two limits apply. The cleanup hook has no `timeout` of its own, so it keeps the 1.5-second default even though the budget grew. And a timeout set on a hook that a plugin provides doesn't raise the budget.